One statement in a key policy has a longer condition than its neighbor, and a developer on a wedding-seating planner suspects a copy error. She considers making the two match.

The difference is part of the sample AWS KMS key policy for customer-managed encryption keys (CMEK) on Claude Platform on AWS. The `AllowClaudePlatformOnAWSCrypto` statement, which allows `kms:Encrypt`, `kms:Decrypt`, and `kms:GenerateDataKey`, has two entries:

```json
"Condition": {
  "StringEquals": {
    "kms:EncryptionContext:anthropic:compartment_uuid": ["<COMPARTMENT_UUID>"]
  },
  "ArnLike": {
    "aws:SourceArn": "arn:aws:aws-external-anthropic:*:<AWS_ACCOUNT_ID>:workspace/*"
  }
}
```

`<COMPARTMENT_UUID>` is the workspace's compartment ID, and `<AWS_ACCOUNT_ID>` is the ID of the AWS account hosting the organization. The `kms:DescribeKey` statement has the `ArnLike` entry alone. With this shape, encryption and decryption are limited to the workspaces whose compartment IDs are listed, while both statements are limited to workspaces in her AWS account. She leaves the conditions as they are.